Kenji runs an MCP (Model Context Protocol) server whose agent loop swaps the tool list between steps: search tools first, editing tools later. He worries that each swap spoils reuse of the earlier prompt, and he went looking for protocol help.

SEP-1577, Sampling With Tools, created 2025-09-30, named two updates it considered needed to make MCP sampling friendlier to caching. The first was cache awareness in sampling. The second was an `allowed_tools` feature, which would switch tools on or off without breaking context caching, matching Kenji's pattern directly. Both were listed as follow-ups outside the SEP's scope. What SEP-1577 actually added to `sampling/createMessage` was `tools` and `toolChoice`, so Kenji cannot count on either caching update from that SEP and should check the current MCP specification before depending on one.